What can an AI security server learn about an upload under Inference hooks' beta file checks for Claude Enterprise organizations? It gets a name and a media type as strings (`file_name`, `media_type`) and a size that is either an integer or null (`size_bytes`). Two objects come on every such request: the outcome of Anthropic's search for labels (`sensitivity_labels`), and either the file or an explanation of why it wasn't sent (`content`). All five sit in the `file` object of a file frame.